**When a tool needs the filesystem, clipboard or local processes**

Some tools have to reach into the operating system, touching the filesystem, the clipboard or processes running locally. Others simply do not exist as a cloud service. For either kind, Claude's web-based remote connector is not the fit, and the connection is made with a desktop extension. It runs on the user's machine and works in Claude Desktop and Claude Code, but not on web or mobile.